A founder budgeting a chart-reading feature has a spreadsheet with one empty cell: how much more each question costs when Claude may ask for enlarged views.

Measurements for the Claude Cookbook zoom tool offer a reference point. The tool crops a region Claude requests and returns it magnified. On Chartography, a Surge AI chart-reading benchmark, mean cost per question at public API prices was:

| Model | Without tool | With zoom tool |
|---|---|---|
| claude-fable-5 | 0.08 | 0.95 |
| claude-sonnet-5 | 0.02 | 0.64 |

The claude-sonnet-5 figures used its introductory price. All four came from a 30-question usage sample on 2026-07-19 and excluded the model judge that graded answers. The zoom runs used prompt caching, while the no-tool runs were single uncached calls. Costs rise because each zoom call re-sends the conversation plus a magnified crop.